**Q: I assumed archiving an environment in the Anthropic Go SDK was just an option on the delete call. Can't find it, though.**

Archive is its own method, with its own endpoint and return type. Both methods are in the beta namespace of the Anthropic Go SDK. `client.Beta.Environments.Delete` sends DELETE /v1/environments/{environment_id} and returns `*anthropic.BetaEnvironmentDeleteResponse`. `client.Beta.Environments.Archive` sends POST /v1/environments/{environment_id}/archive and returns the environment type, `*anthropic.BetaEnvironment`.

```go
// deleteBody is an anthropic.BetaEnvironmentDeleteParams
deleted, err := client.Beta.Environments.Delete(ctx, environmentID, deleteBody)

// archiveBody is an anthropic.BetaEnvironmentArchiveParams
archived, err := client.Beta.Environments.Archive(ctx, environmentID, archiveBody)
```

The params types differ as well, so switching from one call to the other means changing the last argument and the handling of the result.